**Organization sync and repository access**

Organization sync is the process that reads a plugin repository when a Team or Enterprise organization rolls out its plugin through organization settings on claude.ai. It reads the repository through the organization's GitHub or GitLab connection. Because the organization's connection does the reading, members who receive the plugin on their claude.ai accounts need no access to the repository.